# How to Stream Live Zoom Transcripts with RTMS

The partner-built Zoom plugin in the GitHub repository anthropics/knowledge-work-plugins contains an AI Companion Integration guide. For transcripts that arrive while a Zoom meeting is still running, the guide directs developers to the RTMS SDK. These steps follow its example.

**Step 1: Meet the two prerequisites.** Zoom must approve your RTMS access, and you need server infrastructure for WebSocket connections.

**Step 2: Create the client.** Import `RTMSClient` from `@zoom/rtms` and give it three credentials, each taken from an environment variable.

```javascript
import { RTMSClient } from "@zoom/rtms";

const client = new RTMSClient({
  clientId: process.env.ZOOM_CLIENT_ID,
  clientSecret: process.env.ZOOM_CLIENT_SECRET,
  secretToken: process.env.ZOOM_SECRET_TOKEN
});
```

**Step 3: Join the meeting.** The call takes the meeting's UUID, a stream ID and the WebSocket server address.

```javascript
await client.joinMeeting({
  meetingUuid: meetingUUID,
  streamId: streamId,
  serverUrl: "wss://rtms.zoom.us"
});
```

**Step 4: Listen for `transcript` events.** Every event names the speaker in `data.speakerName` and carries the words in `data.text`.

```javascript
client.on('transcript', (data) => {
  console.log(`[${data.speakerName}]: ${data.text}`);
});
```

**Step 5: Process the text.** The guide suggests sending it to AI for sentiment analysis, displaying live captions, or logging it for compliance. Its real-time AI processing pattern develops the first idea. The handler passes `data.text` to your own AI service, gets back a sentiment result and a set of action items, and updates a live dashboard with both.

Full RTMS documentation is in the plugin's `rtms` skill.